**`error.details.error_code` in the Plugins API**

`error.details.error_code` appears in a Claude Enterprise Plugins API error when one status has several causes that you would handle differently. `error.details.plugin_id` or `error.details.plugin_version_id` comes with it when the cause involves one. Errors follow the standard Claude API error shape, and `request_id` is the value to quote when contacting support.

```json
{
  "type": "error",
  "error": {
    "type": "invalid_request_error",
    "message": "...",
    "details": {
      "error_code": "plugin_name_taken",
      "plugin_id": "plugin_01Hq3vX8kZcN2mB7pR4tY9wL"
    }
  },
  "request_id": "req_018EeWyXxfu5pfWkrYcMdjWG"
}
```